To find a given piece of the Zoom Plugin (directory `partner-built/zoom-plugin` in anthropics/knowledge-work-plugins), it helps to start from what is needed. For an overview aimed at users, open `README.md`. Notes on the bundled MCP connectors are in `CONNECTORS.md`, while the bundled Zoom MCP server itself is defined in `.mcp.json`. Every skill and supporting reference is under `skills/`, and the Claude plugin manifest is `.claude-plugin/plugin.json`.